"Dangerous rm command detected!" is the heading of a warning displayed when a hookify pattern for `rm -rf` matches. The text says the command could delete important files, then asks the reader to verify the path is correct, consider using a safer approach and make sure backups exist. Hookify, a plugin in the anthropics/claude-plugins-official GitHub repository, takes this message from the markdown body placed under the YAML frontmatter of its example rule `block-dangerous-rm`.